**Worked example: from a library photo to a print sheet with Passport & ID Photo**

Suppose that Priya needs a passport photo and wants to print it. She keeps a portrait of herself in her MegaScenes library, taken in a room with a bookshelf behind her. The Passport & ID Photo plugin, listed in the Claude marketplace at claude.com/marketplace/plugins/passport-id-photo, makes passport and ID photos from pictures in that library, so her portrait can serve as the starting point.

Going by the plugin's listing, her result would differ from the original portrait as follows.

| Part of the image | In the finished photo |
|---|---|
| Area behind her | A plain white or light grey background in place of the bookshelf |
| Crop and size | Fitted to the passport or ID format that she needs |
| Resolution | 300 dpi (dots per inch) |
| Her face | Not retouched |

At this point Priya has the passport photo itself, which is the plugin's main output. Because she plans to print, she can also have the plugin produce a print sheet. The sheet is optional, and it comes in one of two sizes: 4x6 in, measured in inches, or 10x15 cm, measured in centimetres. If her photo paper is labelled 10x15 cm, the 10x15 cm sheet is the matching choice. Had she wanted only the photo, she could have skipped the sheet, and the picture would still have been cropped, sized and set on a plain background, with her face unretouched.